A real-estate platform has an agent write market reports that get reviewed and revised automatically. The interface prints "Review 0" on the first pass, and the developer suspects a bug.

Nothing is broken. In Claude Managed Agents (beta, header `managed-agents-2026-04-01`), a session with an outcome has a grader that scores the work against a rubric. Each time the grader begins evaluating an iteration loop, the stream emits `span.outcome_evaluation_start`:

```json
{
  "type": "span.outcome_evaluation_start",
  "id": "sevt_01def...",
  "outcome_id": "outc_01a...",
  "iteration": 0,
  "processed_at": "2026-03-25T14:01:45Z"
}
```

Besides `type`, it carries `id`, `outcome_id`, `iteration` and `processed_at`. The `iteration` value counts revisions from zero: `0` marks the first evaluation, `1` the re-evaluation after the first revision, and so on. Adding one before display gives readers "Review 1" for the initial check.